An auditable inventory of AI use, built from an organization's Claude members, conversations, and activity, gives security and compliance teams a base for detecting rogue agents and data leakage. Capsule Security produces that inventory from the Claude Compliance API and adds continuous visibility and audit-ready governance of Claude usage. The API supplies conversation content for Claude Enterprise, while Claude Platform customers receive activity feed events without prompts or model responses.